**Q: What data do I actually get back on a brand-new company in Common Room prospecting, compared with an account we already track?**

The Common Room plugin's Prospector usage guide, part of the prospect skill in anthropics/knowledge-work-plugins, lists seven available fields for a net-new company, which it calls a `ProspectorCompany`: company name, domain, size, industry, capital raised, revenue and location.

An account already in Common Room is an `Organization` record, and the guide describes its available fields as "Everything". That includes signals, scores, CRM data, RoomieAI and community activity. If you want a score or community activity for a company, those appear in the guide's list for `Organization` and are absent from its list for `ProspectorCompany`.